How will the code know that Claude is idle until the tests finish? A developer of a ski resort's lift-pass backend expects some special signal and is preparing a separate parser for it.

No new parser is needed. With async tools on the Claude Messages API, where a slow call is first answered with `status: "running"`, Claude signals this by calling the declared wait tool. The call is a normal `tool_use` block with its own ID. In the documented example with `claude-opus-5-6`, its input is empty, and text for the user comes in the same message:

```json
{ "role": "assistant", "content": [
  { "type": "text", "text": "The tests are running." },
  { "type": "tool_use", "id": "toolu_02", "name": "wait", "input": {} }
] }
```

The application can show the text, recognize `"name": "wait"`, and leave that call unanswered until the tests finish. No request is open meanwhile.